**Q: What's actually bundled in the Spotify Ads API plugin for Claude?**

Its listing in the Claude plugin marketplace names these included components:

- Spotify Ads API Reference
- `account-admin`
- `ads`
- `assets`
- `audiences`
- `build-campaign`

Alongside those, the listing shows an agent named `spotify-ads-request-builder`, which is for translating an advertising task described in natural language into Spotify Ads API calls. There is also a `PreToolUse` entry, described as "Runs before a tool call". The component names mostly match their jobs: `account-admin` handles businesses and ad accounts, `assets` handles creative files, and `build-campaign` creates a full campaign from a plain-text description.